**Worked example: can this eval see a five-point gain?**

A team has a pass/fail eval for its Claude-powered support app and wants to hill-climb on it, meaning change the app in repeated rounds and keep what raises the score. The draft has 25 cases, each run twice. The team would ship a new prompt if the pass rate rose by five points.

A pass-rate eval has a noise floor, the size of score movement that can come from chance alone. It is roughly `1/sqrt(n·reps)`, with n as the case count and reps as the runs per case.

```python
from math import sqrt

def noise_floor(n, reps):
    return 1 / sqrt(n * reps)

print(round(100 * noise_floor(25, 2)))   # 14
print(round(100 * noise_floor(50, 2)))   # 10
print(round(100 * noise_floor(25, 4)))   # 10
```

The draft's floor is about ±14 points, far wider than the five points the team cares about. Twenty-five cases is comfortable to review, but reviewability is not the only test here. A set meant for hill-climbing must also be sized against the change it is supposed to detect.

The last two lines show why cases and reps are one budget: the formula depends on their product. Resolution can come from fifty or more inputs with a random held-out slice, or from a smaller set with more reps per case. Both tens still exceed five, so the team needs a larger product or a larger target.

This comparison belongs before round one. Skipping it risks paying for several rounds and then learning that the eval was too coarse to register the win.